**Q: Code review comment I got: "`max_uses` on the server tool won't bound this turn's cost." Is the reviewer right? We're using Resumable Messages.**

Your reviewer is correct. A server tool's `max_uses` limits one request, and a turn under Resumable Messages (a beta feature of the Claude API) can consist of several requests. The same scope applies to `max_tokens` and `server_timeout_minutes`: all three settings limit a single request, so none of them caps what the whole turn costs.

For a turn-level cap, total the `usage` of the turn's requests and stop at a limit that you choose, if your code resumes each pause. If the SDK does the resuming automatically, set its limit on resuming requests.